**Q: Honestly, I doubt a two-sentence system prompt changes much. Can you show me a real before-and-after with Claude on Amazon Bedrock?**

The difference shows up when you test one question both ways. Take this role-based system prompt, passed in the `system` parameter of the `converse` call:

"You are an AWS cloud support specialist. Your job is to answer user queries related to cloud hosting services on AWS."

Then ask "How do I host a Postgres database?" Without the system prompt, Claude gives a comprehensive answer covering multiple cloud providers and self-hosting options. With it, the answer focuses only on AWS solutions like RDS, Aurora and EC2-based deployments, includes AWS-specific setup steps and mentions no competitors.